**Confirming that added memory raised the read limit**

Suppose a self-hosted Claude Managed Agents server's container goes from a 6 GiB memory limit to 10 GiB while `limits.max_event_read_bytes` stays at its default. The amount of one thread's events that the server can read into memory should then move from 1 GiB to 2 GiB. To check the figure that the server is really using, open its startup log and find the line marked `event read limit`.